**Q: Long ago we capped the egress gateway's memory at `512Mi` in our sandbox values file. Is that still enough for self-hosted Claude Managed Agents 0.20.0 on Kubernetes? We're on 0.17.0 today.**

Raise it. When you upgrade from 0.17.0 or earlier with the egress gateway, set `egress.gateway.resources.limits.memory` to `1Gi` in either of two cases: your sandbox values file has a lower limit, as yours does, or you pass `--reuse-values`.

```yaml
egress:
  gateway:
    resources:
      limits:
        memory: 1Gi
```

With less than `1Gi`, the egress gateway can run out of memory and cut off your sandboxes.